Rosa maintains the container image for her team's Claude Code runners, which don't use Anthropic-managed git. Claude already reaches GitHub with long `curl` commands, but the team would rather see it use GitHub's own command-line tool.

Behind the self-hosted Agent Proxy (public beta), `gh api` can work with the saved Bearer credential for `api.github.com`. Rosa makes two changes. She installs the GitHub CLI in the runner image, and she sets a placeholder in the runner's environment:

```
GH_TOKEN=unused
```

The placeholder exists because `gh` needs a token to start. A real token there would give no access, as the proxy removes the session's `Authorization` header on requests to github.com and its subdomains. The `gh pr` commands still fail, because they call the GraphQL API that the proxy doesn't carry.